A practice manager at a small advisory firm wants to know which portfolio numbers Claude treats as another system's work when it prepares client material. The answer is in Anthropic's Claude for Financial Advisors plugin, a set of Claude Cowork workflows that draw live data from a firm's tools through third-party connectors.

The plugin's file `partials/rules/platform-analytics.md`, headed "Reading platform analytics", covers every figure and finding that a connected platform computes about a portfolio and returns. It names them: the portfolio's allocation and closest model, its risk, its stress scenarios, its fund health and fund ideas, and an exposure breakdown by asset class. The test is where the item came from. If the platform computed it about the portfolio and sent it back, these rules govern how Claude reads and reports it.